**Attention as the limiting resource**

Once Claude is handling routine cases across several channels and tasks, the scarce resource is the attention of the person who reviews its decisions. To spend that attention well, the person should tell Claude to collect its questions into groups and to attach a recommendation to every decision it raises. This practice applies to ongoing jobs delegated to Claude through Claude Tag.